**GitLab support added in Claude Code 2.1.259**

GitLab users saw two differences in Claude Code after the September 2, 2026 release, version 2.1.259. A merge request appeared as `MR !N` in the collapsed tool summary and updated the MR badge in the footer, because Claude Code had learned the `create`, `merge`, `close`, `reopen`, `note` and `update` subcommands of `glab mr`. Anyone who tried the GitHub app installer in a GitLab repository was told that it works only for GitHub and was directed to the GitLab CI/CD docs. That installer is `/install-github-app`.